Both `idle` and `running` sessions in Claude Managed Agents accept events, and messages are queued and processed in order. Two exceptions apply. A session waiting on the client (`stop_reason: requires_action`) and a session paused at its budget (`budget_reached`) accept only settle events, which resolve work already in progress: `user.tool_confirmation`, `user.tool_result`, `user.custom_tool_result` and `user.interrupt`. With async tools, a session waiting on the client usually accepts a `user.message` as well.